Not every existing workspace on Claude Platform can take Enterprise Frontier Safeguards (EFS) through the usual procedure. One that is linked to a single customer goes by the separate rules for linked workspaces, and the procedure leaves out the Default Workspace. In a third case EFS can't be enabled at all and a new workspace is needed: when the existing one is on Legacy zero data retention (Legacy ZDR).